# Decision Guide: How Much Language Testing Does Your Claude Application Need?

Anthropic publishes Global-MMLU results for Claude Fable 5.2, Claude Opus 5.6, Claude Sonnet 5.6 and Claude Haiku 5.5. Global-MMLU is a multilingual benchmark, and each result is a percentage of that model's own English score. The results help you decide where to focus testing once you have a model in mind.

**Is your language in the table?** The reported non-English languages are Arabic, Bengali, Chinese (Simplified), French, German, Hindi, Indonesian, Italian, Japanese, Korean, Portuguese (Brazil), Spanish, Swahili and Yoruba, 14 in all. Absence from that list does not mean Claude lacks the language. Claude is capable in many others, and the way to find out how well it serves yours is to test it on your use case.

**Are you using Claude Sonnet 5.6?** Its scores run from 95.0% in Yoruba up to 99.2% in Spanish.

**Are you using Claude Haiku 5.5?** Its scores run from 87.0% in Yoruba up to 98.1%, a top figure shared by Spanish and Brazilian Portuguese.

**Do your users write in Yoruba, Swahili or Bengali?** These three are the bottom of the table:

| Language | Claude Sonnet 5.6 | Claude Haiku 5.5 |
| --- | --- | --- |
| Yoruba | 95.0% | 87.0% |
| Swahili | 97.7% | 94.0% |
| Bengali | 98.0% | 95.4% |

Read that table down a column. The columns have separate English baselines and do not rank the two models.

The general pattern is that Claude is particularly strong in widely spoken languages and keeps meaningful capabilities in languages with fewer digital resources.